**Readiness checklist before a first project tag report (Python SDK)**

Work through these items in order when a Claude Enterprise organization wants cost by claude.ai project and project tag from the Usage and Cost Analytics API. The feature is in beta. A project tag is a label on a project, with a key and a value.

1. **Confirm access to project tags.** The support article "Track spend by cost code with project tags" covers who has access and how tags are set up.
2. **Tag the projects.** Either claude.ai or the Admin API can put the tag on a project.
3. **Derive the tag key.** The tags page under **Organization settings** in claude.ai shows each tag's name. The key is that name in lowercase with underscores where the spaces were, so **Cost code** gives `cost_code`.
4. **Obtain the right credential.** The primary owner turns on the Analytics API and creates an Analytics API key with the `read:analytics` scope. A key that belongs to a parent organization can't report by project tag.
5. **Export the key** as `ANTHROPIC_API_KEY` and install the latest SDK.

With those done, this request returns November 2026:

```python
import anthropic

client = anthropic.Anthropic()

rows = client.beta.organization.analytics.cost.list(
    starting_at="2026-11-01T00:00:00Z",
    ending_at="2026-12-01T00:00:00Z",
    group_by=["claude_project_id", "tags.claude_project[cost_code]"],
    limit=1000,
)
```

Only the part inside the brackets is yours to edit. An organization whose key is `client_matter` writes `tags.claude_project[client_matter]`, leaving `claude_project` exactly as it appears. To report on another month, change both dates.